The prompt of Claude Code Action's basic auto-review example closes with three instructions on how Claude delivers its feedback on a pull request:

```
Use `gh pr comment` for top-level feedback.
Use `mcp__github_inline_comment__create_inline_comment` (with `confirmed: true`) to highlight specific code issues.
Only post GitHub comments - don't submit review text as messages.
```

General remarks go through the first command, code-specific remarks go through the inline tool, and review text is kept out of messages.